A clinical reviewer receives a packet in which the physician's notes are sparse and hard to follow. She worries that an automated review will pull out shaky details and carry on as though they were solid.

The prior-auth-review-skill in Anthropic's anthropics/healthcare repository covers this under data quality issues. When confidence in the clinical data extraction falls below 60%, the skill tells Claude to warn the user, showing the confidence score and the areas where confidence is low. The reviewer can then see which parts of the record are in doubt.

Claude offers her three options at that point. She can continue the prior authorization review, request additional documentation, or abort. The skill's general rule for errors also applies: messages should be clear and actionable and give the user options for resolution.